**Tidying up connected apps without emptying a checklist**

Oren manages a community theater. He wants to prune the apps linked to Claude, but his iPad has a Claude-made rehearsal checklist full of items he typed in.

The checklist is a Home Screen widget from Claude for iOS, a beta feature on the Pro, Max, and Ultra plans. Three actions involving connected apps (connectors) erase what he entered:

- Disconnecting or turning off an app the widget uses
- Taking back the widget's access to an app
- Disconnecting or turning off an app that the widget's scheduled task uses, but only if Claude listed that app in the widget

Before disconnecting anything, Oren should work out whether the checklist or its task relies on that app. Entries are saved only on the device and aren't in backups, so he should copy out anything he needs first.